**How does the Claude Agent SDK actually run my agent? Is it just a wrapper around HTTP calls?**

I assumed the Claude Agent SDK was a thin client that sends requests from my own process. A colleague says something else gets launched. Who's right?

**Answer:** Your colleague is right. The Claude Agent SDK is a library for building autonomous AI agents in code, with Claude's capabilities behind them. When your program uses it, the SDK starts a Claude Code CLI process as a subprocess, meaning a child process of your application. The SDK and that child process exchange messages through standard input and output (stdin/stdout), and this is how tasks get carried out autonomously. Keep this design in mind when debugging, since some common errors are failures to spawn that Claude Code process.